Over a year, a property-management team's instructions for Claude have grown to cover move-ins, repairs and lease renewals, each with many steps and branches. All of it sits in one long file, although any request needs just one procedure.

The file in question is `SKILL.md`, the main instruction file of an Agent Skill. When workflows become large or complicated with many steps, consider moving them into separate files and telling Claude to read the appropriate one for the current task:

```markdown
**Move-in?** See [move-in.md](move-in.md)
**Repair request?** See [repairs.md](repairs.md)
**Lease renewal?** See [renewals.md](renewals.md)
```

Once Claude loads `SKILL.md`, every token in it competes with conversation history and other context, while additional files are read only as needed. Each workflow file should link directly from `SKILL.md`, one level deep, because Claude might only partially read files that are referenced from other referenced files.